A permissions policy in Claude Managed Agents makes sensitive actions wait for a human. In an incident response example, the policy fires before an agent's incident summary is posted to Slack. A person sees the draft on screen and approves it, and the message goes out only after that approval has been given.